The Clinical Laboratory Improvement Amendments (CLIA) of 1988 appear in Section 8.2 of the clinical trial protocol template in the anthropics/healthcare clinical-trial-protocol skill, under laboratory evaluations. The template says compliance with CLIA should be addressed. If such compliance is not required, the protocol should include a brief discussion explaining why. Writers are also asked to state whether any laboratory tests that will be used, such as diagnostics, are being developed concurrently or are commercially available.